Searching his plugin listing a third time, a developer at a civil engineering consultancy still can't find the Anthropic-made add-on that five project teams want Claude to have in Slack.

It won't appear, because the Plugins API doesn't list plugins that Anthropic published. He can discover the ID by comparing two reads of a Claude Tag Bundle, the object that gives Claude tools in the Slack channels and workspaces it's attached to:

1. Choose a Bundle that should run the plugin, and read its plugins with the Claude Tag API.
2. Add the plugin to that Bundle in claude.ai.
3. Read the plugins again. The new `plugin_` ID is the one he wants.

The ID also works with other Bundles, so one manual step supplies it for the remaining four teams. The Claude Tag API is in beta, for Claude Enterprise organizations only.